Linked billing on Claude Platform (part of the Claude Platform OAuth beta) offers two ways to charge a linked customer, and the choice depends on who runs the code that calls Claude. Billing as your operator service account fits when your own back end sends every request that bills a customer. The customer's own OAuth access token fits when code that you don't fully control calls Claude for one customer, as in an agent's sandbox or a single-tenant deployment.